Searching the channels of a user or of an account in Zoom Team Chat does not use a read scope. In the OAuth scope tables bundled with the Zoom plugin for Claude (`partner-built/zoom-plugin` in `anthropics/knowledge-work-plugins`), this search endpoint carries a write-type granular scope. A developer choosing scopes for channel search should therefore look under `write`, where the two listed forms are `team_chat:write:search_channels` and its admin variant, `team_chat:write:search_channels:admin`.